Owen administers a Claude Enterprise organization whose staff work with Claude in Slack channels. He wants to script the setup in Ruby: adjust how Claude replies per channel, change shared instructions, and report on how much people use it.

The Claude Tag endpoints in the Anthropic Ruby SDK serve this purpose. Version 2.3.0 (2026-10-23) added Claude Tag endpoints for Claude Enterprise organizations. Version 2.8.0 (2026-11-10) added `reply_mode` to Claude Tag Slack channel settings, and it added Claude Tag metrics to the analytics summaries and users reports. Version 2.9.0 (2026-11-16) added Update Bundle, which sets a Claude Tag Bundle's instructions, and began returning those instructions on the Bundle.

With 2.9.0 or later, Owen can set `reply_mode` on a channel, change a Bundle's instructions through Update Bundle, and pull Claude Tag metrics from the two analytics reports.